**Claude API status codes and their error types**

Each HTTP status code that the Claude API returns for a failure pairs with an error type string:

| Status | Error type |
| --- | --- |
| 400 | `invalid_request_error` |
| 401 | `authentication_error` |
| 402 | `billing_error` |
| 403 | `permission_error` |
| 404 | `not_found_error` |
| 409 | `conflict_error` |
| 413 | `request_too_large` |
| 429 | `rate_limit_error` |
| 500 | `api_error` |
| 504 | `timeout_error` |
| 529 | `overloaded_error` |

The type string appears as `type` inside the top-level `error` object of the JSON response.